No approval prompt appears when the starter agent on self-hosted Claude Managed Agents uses a tool. Ask it to run a shell command with the bash tool, and it goes ahead without checking with you. This comes from its Markdown definition, `quickstart-agent.md`, which grants the built-in tools and lets the agent run them unprompted. In the file's frontmatter, the tool type under `tools:` is written as `- type: agent_toolset_20260401`.